**`scan_did_not_finish` and `scan_unavailable`**

These two `reason` values appear in a plugin version's `content_scan` object in the Plugins API when `status` is `errored`.

- `scan_did_not_finish`: the content scan did not finish, or its result is no longer available. Get a new scan.
- `scan_unavailable`: the content scan could not run, or its result is unavailable at the moment. Check the unavailable result before doing anything else, starting by reading the version again after a few minutes.